**The conversation arrived, but the latest edits didn't**

Yuki, a mobile developer on a Max plan, relocated a Claude Code cloud session into her team-app effort. The discussion and the screenshots she attached are all there, yet the code changes Claude made in the last hour are nowhere to be seen.

This is how **Move to project** works in Claude Code Projects, which is in public beta. For a cloud session, a new thread (a separate session inside the project) starts from a copy containing the session's messages and the files you attached. Work that Claude hasn't pushed to the repository is left out.

The original sits with Yuki's archived sessions, where she can delete or unarchive it; unarchiving within 14 days of the move keeps it. The option is available on Pro, Max, Ultra, and Team plans if you have Projects, and not on Enterprise plans.